Building the image for a container that serves one self-hosted Claude Managed Agents session means picking the command it starts with. If the session uses no memory stores, the CLI command `ant beta:worker run` is an acceptable choice. Sessions that do attach stores need something able to mount them, which the `ant` CLI worker cannot do. For those, start the container with the SDK worker from Python, TypeScript or Go; in Python the call is `EnvironmentWorker(...).handle_item()`.